# Worked example: a moving circle as a Slack emoji GIF

This example applies Anthropic's `slack-gif-creator` skill (from the `anthropics/skills` repository) to a small task: an outlined circle that travels down an emoji GIF.

**Setting the parameters.** The skill lists 10-30 FPS and 48-128 colors, with lower values giving smaller files, and it keeps emoji GIFs under 3 seconds. The example takes 10 FPS and 48 colors. Twelve frames at that rate last 1.2 seconds.

**Following the workflow.** The skill's three steps are to create a `GIFBuilder`, generate PIL frames in a loop and add each one, and save with optimization.

```python
from core.gif_builder import GIFBuilder
from core.easing import interpolate
from PIL import Image, ImageDraw

builder = GIFBuilder(width=128, height=128, fps=10)
num_frames = 12

for i in range(num_frames):
    frame = Image.new('RGB', (128, 128), (240, 248, 255))
    draw = ImageDraw.Draw(frame)
    t = i / (num_frames - 1)
    y = interpolate(start=0, end=80, t=t, easing='ease_out')
    draw.ellipse([44, y, 84, y + 40], fill=(255, 200, 0), outline=(40, 40, 40), width=3)
    builder.add_frame(frame)

builder.save('output.gif', num_colors=48, optimize_for_emoji=True)
```

**Reading the motion.** The variable `t` is progress from 0.0 to 1.0, and `interpolate` from `core.easing` turns it into smooth rather than linear movement. Besides ease_out, the choices are linear, ease_in, ease_in_out, bounce_out, elastic_out and back_out.

**Reading the drawing.** Circles and ovals come from `draw.ellipse`. The other PIL `ImageDraw` primitives in the skill are `draw.polygon` for stars, triangles and any polygon, `draw.line` for lines, and `draw.rectangle` for rectangles. The outline here is `width=3`, which satisfies the rule to always use `width=2` or more; the skill considers `width=1` choppy and amateurish and wants results that look polished rather than like placeholder graphics.